**Streamed answers missing from the trace**

The team behind a recipe generator wants to read Claude's replies in their observability platform. They enabled content mode in the Anthropic SDK's OpenTelemetry tracing, the setting that puts prompts and responses into spans (`ANTHROPIC_OPEN_TELEMETRY_TRACES_CONTENT_MODE=content`). The spans for streamed requests still carry no reply.

For streams, content mode alone is not enough. The `anthropic.messages.create` span holds the model response only if the stream is read through a particular method, which differs by language:

| SDK | Method |
| --- | --- |
| Python | `messages.stream()` |
| Go | `Messages.NewStreaming()` |
| Java | `messages().createStreaming()` |
| C# | `Messages.CreateStreaming()` |
| PHP | `messages->createStream()` |
| Rust | `create_stream(params).accumulate()` |

A stream consumed any other way leaves the response out of the span. The team should switch their streaming code to the method for their language and keep content mode on, since the default mode is `metadata_only`.